**How a federation rule decides whether a JWT qualifies**

Before an Anthropic federation rule mints an OAuth access token for an external OIDC identity, the verified JWT (JSON Web Token) has to meet the rule's conditions. Every matcher field that has been filled in must pass, so a rule populating both `audience` and `subject_prefix` needs both to succeed. The other two available fields are `claims` and `condition`. All four are grouped under the rule's `match` attribute, which the `anthropic_federation_rule` Terraform data source exposes.